The service agent for Claude Models on Google Cloud (Anthropic managed) is created in a Google Cloud project when you enable `claude.googleapis.com`, the service that serves the product's API. This agent holds role grants that need to stay in place. Don't remove them, because without those grants Claude Models on Google Cloud (Anthropic managed) stops working in that project.